# Instructor's plan for a hands-on Claude API workshop

**Audience:** developers working on their own laptops who have not used the Claude API before.

**Before the session.** Ask each attendee to have a Claude Console account at `https://platform.claude.com/`. That account and a way to authenticate are the two prerequisites for the API. The second one is covered in class.

**Part 1: define the subject.** Explain that the Claude API is RESTful, lives at `https://api.anthropic.com`, and lets a developer's code use two things: Claude models and Claude Managed Agents.

**Part 2: try it without code.** Send everyone to the Console's playground at `platform.claude.com/playground`, where the API can be tried in a browser.

**Part 3: sign in.** Tell attendees that the authentication method follows from where code runs. Theirs runs on their own computers, so they sign in with the CLI:

```bash
ant auth login
```

Mention that the CLI sign-in route can also yield an access token for anyone who wants to send direct HTTP requests.

**Part 4: show a first endpoint.** Present the Models API. `GET /v1/models` lists the available Claude models with their details, which gives the class real model names to work with.

**Part 5: argue for an SDK.** Ask what a homemade HTTP client would have to handle, then compare the answers with Anthropic's official SDKs. They take care of authentication and request formatting, and they provide type-safe requests and responses, built-in retry logic and error handling, streaming support, request timeouts and connection management.